**Code Mode refused a big file read in a script. Is there a size cap? Also, I remember scripts getting rejected for defining `log`.**

There is a cap. Claude Code 2.1.329 (November 19, 2026) changed Code Mode, where Claude's scripts make tool calls, to refuse a script's read of a line range over 256 MiB, since such a read could use gigabytes of memory. That change came with a fix for reads of very long lines timing out.

Your memory of the rejection matches older behavior. Code Mode used to refuse a script that declared its own `log`, `preview` or `sleep`. Version 2.1.329 changed it to run those scripts.